**Q: Is there any room left to tune sampling on Claude Opus 4.7 or newer? Setting `top_p` to 1 seems like the harmless choice.**

There's no range to tune, and 1 isn't harmless. On Claude API version `2023-06-01`, Claude 4.7 and later models and Claude Mythos Preview accept exactly one value per parameter: `temperature` 1 and `top_p` 0.99. They don't accept `top_k`.

On Claude 4.7 and later models, `top_p` 1 returns a 400 error, even though the field's description allows 0.99 or more. Trust the narrower rule. Sending the two accepted values together fails as well, since a request with both `temperature` and `top_p` returns a 400 error. On API version `2026-10-21`, none of the three parameters is accepted.